**One merge from start to finish in the single-agent-loop-kit**

This timeline follows step 2, "Merge two subagents", of Anthropic's single-agent-loop-kit, in which Claude combines a pair of subagents and scores the change on an eval.

**First, coverage.** Before any edit, Claude runs this for both agents:

```bash
python3 <skill folder>/scripts/chain_coverage.py <traces file> .claude/hillclimb/<flow> baseline --exclude <router> --agent <name>
```

Each listed chain needs a baseline task that runs it in full and grades its end.

**Second, the change.** The prompts, tools and router entries are combined. If both subagents are thin and the merged agent would obviously be folded next, step 3 can fold the pair directly into the main agent instead, which remains one change with one eval run.

**Third, measurement.** The eval runs as the next variant. Claude writes `change.md` in the variant directory, with a one-sentence first line saying what changed and the rest saying why, and then compares:

```bash
python3 <skill folder>/scripts/compare.py .claude/hillclimb/<flow> <last kept variant> <this variant>
```

**Fourth, the check-in.** Claude reports what it found, recommends keep, fix, revert or more reps with the reason, and names the next worklist item with its token estimate from `estimate.py`. More reps is the advice when the result is worse by a single rep on a task the merge should not touch and the trace shows no cause. The check-in ends on one question: "Keep it and go on to <next item>? keep and go on / keep and stop / fix / revert".

**Last, the record.** The person decides, and the item is ticked in `PLAN.md` with the numbers and their decision. A kept merge means deleting the old pair's code and prompts and adding an inventory row for the merged agent, with a verdict of its own.